**Q: My site is on Webflow, I collect signups with Tally, and I schedule posts in Buffer. I didn't spot those in the main categories for the Zapier connector. Does that mean they're unsupported in Claude?**

No, all three are supported. After its job-by-job categories, the Zapier connector's listing in the Claude marketplace adds a further line of apps beginning with "Also." That line names Tally, Squarespace Forms, Wix, Gravity Forms, Webflow, Calendly, Buffer, RingCentral, Google Calendar and Google Docs. Webflow, Tally and Buffer are all on it. The listing puts the connector's overall reach at 10k+ apps, so the names it prints are only a small part of the total.